To shorten a long review list, a toy maker's IT developer proposes hiding every middle-tier scan result for the company's Claude plugins, reasoning that only outright failures matter.

That filter hides more than small findings. In the Plugins API for Claude Enterprise organizations, a `content_scan.assessment` of `warn` has two possible meanings: the scan found something that does not block use, or the scan failed and was then allowed in claude.ai. Leaving `warn` out makes sense only for a team that accepts every failed scan allowed there.

A better way to trim the list is to keep both `warn` and `fail` (a finding that blocks use) and sort by `content_scan.reason`, which names the main concern for either verdict, such as `guardrail_tampering`. The sort must handle `null`, because `reason` is `null` when the scan reported no main concern.